**Refusals and fallbacks in the Claude Java SDK**

A response from the Claude API reports why it ended through `stopReason()`, which the Java SDK returns as an `Optional`. When the value equals `Optional.of(StopReason.REFUSAL)`, the request was refused, and the response also carries structured information in `stopDetails()`. Its two fields, the category and the explanation, are each an `Optional` too:

```java
response.stopDetails().ifPresent(details -> {
    details.category().ifPresent(category -> System.out.println("Category: " + category));
    details.explanation().ifPresent(explanation -> System.out.println("Explanation: " + explanation));
});
```

Refusal fallbacks name other models to turn to after a refusal, and they are opt-in. Without them, a refused request simply stops. For Claude Fable 5.2 (`claude-fable-5-2`), new code should include the server-side `fallbacks` parameter by default. It is a beta feature: it belongs on the beta messages call and uses the beta header `server-side-fallback-2026-07-01`.

In Java, two calls on the beta `MessageCreateParams.builder()`, from `com.anthropic.models.beta.messages`, turn it on:

```java
.fallbacksDefault()
.addBeta(AnthropicBeta.SERVER_SIDE_FALLBACK_2026_07_01)
```

A developer who wants to choose the fallback models lists them explicitly:

```java
.fallbacksOfFallbackParams(List.of(
    BetaFallbackParam.builder().model(Model.CLAUDE_OPUS_4_8).build()))
```

Some providers lack server-side fallback support. For those, the Java SDK supplies `BetaRefusalFallbackInterceptor`, which handles refusal fallback on the client side.